**URL elicitation in the MCP Inspector TUI**

URL elicitation is the `url` mode of elicitation, in which an MCP server's request carries a message and a URL. The MCP Inspector TUI (the Inspector's terminal interface) shows both in a full-screen dialog that responds to four keys:

| Key | Action |
| - | - |
| `o` | Open the URL in the browser (http and https only) |
| `Enter` | Report it done |
| `d` | Decline |
| `Esc` | Cancel |

A URL with any scheme other than http or https is not opened by `o`.